A university student preparing a class talk on young security companies wants one example of a firm whose software works through security alerts on its own, without a person reviewing each one first. Kai fits that description. It is a cybersecurity startup based in North America, and its product is an AI-native platform for autonomous defense, according to the Kai case study on claude.com.

The student can explain the division of labor simply. Claude serves as the platform's analysis layer. With it, the platform investigates security findings, triages them (sorts out which ones matter), and remediates them (fixes them) autonomously. The coverage spans three areas that the case study names: application security, enterprise and infrastructure. The case study lists Claude Platform as the product Kai uses and AWS as its partner.